**Identifying an organization in a Compliance API listing**

To tell one organization from another in the Claude API's List organizations results, use the unique identifier, a UUID-format string like `a1b2c3d4-e5f6-4789-a012-3456789abcde` found in the `uuid` field. A label such as "Acme Corp" is in `name`. The moment the organization was created is an RFC 3339 timestamp in `created_at`. Its kind is reported in `organization_type`, the one optional field of the four. These fields make up each organization object that `GET /v1/compliance/organizations` returns.